**How citations change Claude's response**

Enabling citations on a document makes Claude's response more complex. Citations are references to where Claude found information in a provided document, and with them turned on, Claude returns structured content that includes citation information rather than simple text. An application using Claude on Google Cloud's Vertex AI therefore has this structure to read once a document block contains the following Python field:

```python
"citations": { "enabled": True }
```